A PPT template skill generated from a user's PowerPoint file needs a name, and in Anthropic's anthropics/financial-services repository that name is drawn from the company or template name, which Claude is told to gather. Claude is also to find out the primary use cases, such as pitch decks, board materials or client presentations. Both items are collected ahead of running the skill workflow. They make up step 3 of `ppt-template`, the financial-analysis plugin's slash command for creating such skills.